# Questions and answers on the tools of Supermetrics Marketing Analytics

Supermetrics Marketing Analytics, a plugin for Claude, comes with a set of named tools that its Claude marketplace listing enumerates.

**Which tools have names about querying data?**
Two names mention queries: `data_query` and `get_async_query_results`.

**How many discovery tools are there?**
There are three, each ending in `_discovery`: `data_source_discovery`, `accounts_discovery` and `field_discovery`.

**Is any tool named after a single marketing platform?**
Yes, `instagram_insights` is. No other tool name refers to an individual ad or social platform.

**What are the management tools?**
Six tools begin with `manage_`:

- `manage_campaign`
- `manage_social_media`
- `manage_dashboards`
- `manage_business_context`
- `manage_audits_and_monitors`
- `manage_user_and_team`

**Which names contain `get` or `read`?**
Besides `get_async_query_results`, they are `get_dashboards`, `get_business_context`, `get_user_and_team`, `get_today`, `get_support_tickets`, `campaign_and_resource_get` and `read_audits_and_monitors`.

**What else is in the set?**
The remaining four are `creative_picker`, `marketing_utilities`, `supermetrics_guide` and `contact_supermetrics`. The last two are the only tools with the Supermetrics name in them.

**What work do these tools serve?**
By the listing's account, the plugin lets users query data, analyze performance and manage ad campaigns across 200+ platforms, in advertising, analytics, social media, CRM (customer relationship management), ecommerce and email marketing.